**Why a Bash command ran unprompted and unsandboxed in Claude Code**

If Claude Code ran a Bash command without asking the developer and outside the sandbox, one explanation is an approving hook from the Enterprise Admin Console. Organizations can deliver hooks from that console to Claude Code 2.1.336 or later, and such a hook can approve tool calls as well as block them. Approval skips the developer's prompt unless a deny or ask rule matches the call. It doesn't place Bash in the sandbox, so the command stays outside it while nothing turns the sandbox on. The approving answer is `allow`.